Suspecting a flaky network, a wind farm planning team files a bug: their Claude assistant gets a 404 whenever it reports a finished airflow simulation, but only in certain conversations.

The network is not needed to explain it. The assistant uses message threads on the Messages API (beta header `message-threads-2026-08-12`), which keep a conversation on the server so each continue request sends only new messages. The simulation output is a late result, an async tool's result sent on a later request, and some threads don't accept late results at all. The sole signal is the 404 itself, with `error.details.error_code` set to `"thread_not_found"`. It gives no reason, and no API exists to read a thread beforehand.

Handle the error by replaying your own copy of the conversation, result included, with `"thread": {"type": "create"}`. On some threads, each request with a later result returns the same error again.